Helpers in the Anthropic SDK for Rust, the hand-written conveniences of the `anthropic` crate, do not clean up, guess or repair unless their docs say so. The `CLAUDE.md` of anthropic-sdk-rust spells out two consequences. A reply, meaning the model's message, goes back into a request as it came. A reply that does not fit its type is an error. The file adds that a cost is asked for at the call, as with `accumulate()`, and that whatever clones or buffers says so in its docs.